Wedding guests' dietary notes go into an agent that builds seating charts, and the planner wants to see its progress the moment anything happens. The developer worries that a connection held open through a long, quiet stretch of work will simply drop.

The streaming endpoint of Claude Managed Agents is built for this case:

```
GET /v1/sessions/{id}/events/stream
```

It sends the session's events in real time as Server-Sent Events (SSE), a format in which the server pushes messages down one open HTTP response. The connection is long-lived, so the client should expect it to stay open and should not wait for a finished response body. The server sends periodic heartbeats to keep the connection alive. In the Python SDK, `client.beta.sessions.events.stream()` consumes this endpoint and handles timeout and retry.